Until now, the two founders of a birdsong-logging app have tracked account changes in a shared chat thread. They use the Claude API through a standalone Claude Console organization, one with no parent organization, and want a record they can pull from code.

The Activity Feed of the Compliance API provides it, and setup takes two steps:

1. An organization admin opens `platform.claude.com/data-controls/compliance` and turns on the **Compliance API** toggle. The change takes effect immediately and starts activity recording.
2. The admin creates a new Admin API key (`sk-ant-admin01-...`) on the Admin keys page of the Claude Console. That key reaches the Activity Feed.

Self-service access applies to eligible standalone organizations. The founders skip Compliance Access Keys, which are available only within a Claude Enterprise tenant, and store the Admin API key in a secrets manager.